# New key, new question for a radio network's Rust service

A regional radio network generates programme blurbs with a Rust service that calls the Claude API. An administrator has just handed the developer a service account key scoped to the whole organization, and the developer asks whether pasting it in is all that is needed.

There is one more step. When the API key is a personal or service account key scoped to the organization, the workspace ID has to be set in a request header named `anthropic-workspace-id`. The Anthropic Rust SDK, which is in beta, has a per-request option for selecting the workspace, described under "Select a workspace" on the Developer API keys page.

If the network later reconsiders how the service signs in, Claude Platform's authentication options include Workload Identity Federation.